**Sending a decision from a web page back to Claude Code**

Some decisions are easier to make by dragging things around than by typing. Sorting open issues is one: you move cards between Now, Next, Later, and Cut columns until the order looks right. To get that final ordering back into your Claude Code session, the page needs a way to turn it into text for the terminal. Ask Claude Code for an artifact, its interactive claude.ai page (on Pro, Max, Ultra, Team, and Enterprise plans), and request an export control such as a "Copy as prompt" button.